**Prompt review: three prompts for a briefing workflow in Claude Cowork**

A teammate drafted these prompts around `/brief`, the Legal plugin's skill for cited answers about past decisions.

```
1. Customize the /brief skill from the Legal plugin.
```

Too thin. Tell Claude where your decisions live, how your reviews are structured, and which format you read fastest. Claude will go through your document store and templates, rewrite the skill, and present it as a file card. Remember to select **Save plugin**, which adds it to your account.

```
2. Our reviews are in [document store]. Look there and run /brief on whether [the new request] changes [the prior review].
```

Longer than needed. The tailored skill already knows where reviews live, so this is enough to get a cited answer in minutes: `/brief does [the new request] change our conclusion on [the prior review]?`

```
3. Draft a reply to [the product manager] in Slack.
```

This leaves the ticket open. With both connectors in place, one prompt does both jobs:

```
Draft a reply to [the product manager] in Slack — my view: [my call]. Then close the ticket in Jira: post my decision, link the source review, and mark it done.
```

Gmail also works for messaging, and Linear or Asana for tracking. In Manual mode Claude asks before it sends or changes anything, except for tools set to Always allow.

The same setup carries over to support and escalations, compliance and risk, finance, and engineering on-call: get a skill that knows where decisions are recorded, schedule it, run a brief and verify the source line, then close the loop with a connector.